**An assistant that uses tools only when it chooses to**

An order-support assistant built on the Claude Messages API might be given three tools: `get_order_info`, `send_email` and `create_invoice`. Some customer messages call for one of them, while a greeting needs only a written answer. To keep four outcomes open (any one of the three tools, or a plain response without a tool call), the request lets Claude decide. The setting for that, supported on all Claude models, is a `tool_choice` parameter of `{"type": "auto"}`.